**Code review: task budget handling in a Python agent loop**

The change under review adds a task budget, the beta Claude API feature that gives Claude an advisory token total for an agentic turn. The loop uses the Python SDK, resends the full history in `messages` on every request, and lowers its own variable `left` each time.

```python
with client.beta.messages.stream(
    model="claude-opus-5-6",
    max_tokens=128000,
    output_config={
        "effort": "high",
        "task_budget": {"type": "tokens", "total": 64000, "remaining": left},
    },
    messages=messages,
    betas=["task-budgets-2026-03-13"],
) as stream:
    response = stream.get_final_message()
```

**Approved: request shape.** `task_budget` belongs inside `output_config`, `type` is always `"tokens"`, and the beta header is passed in `betas`. The `total` of 64000 covers thinking, tool calls, tool results and output.

**Change requested: remove the per-request decrement.** `remaining` is optional, holds a remainder carried over from a prior request, and falls back to `total` if omitted. The countdown that `claude-opus-5-6` sees tracks tokens processed in the current loop rather than tokens resent, so the client's tally might not match it. Shrinking `remaining` while resending everything under-reports the budget, which makes the model finish earlier than it needs to. Set a generous total and let the model self-regulate:

```python
"task_budget": {"type": "tokens", "total": 64000}
```

**Note: a request is not a turn.** The budget spans one turn, which is everything done in response to a user message without tool results, and this loop's many requests can all belong to it. Each message containing `tool_result` blocks continues the same turn, even with extra text attached, so those requests get no fresh budget.